A developer at a freight company is planning a back-office assistant that must read photographed delivery slips, work through long carrier contracts, and answer drivers in Polish and Spanish. She assumes she needs a separate vendor for each job.

Current Claude models cover this mix. Claude Fable 5.2, Claude Opus 5.6, Claude Sonnet 5.6 and Claude Haiku 5.5 excel at reasoning, coding, multilingual tasks, long-context handling, honesty, and image processing. All four accept text and image input and return text, and each has a 1M-token context window. The slips call on image processing, the contracts on long-context handling and reasoning, and the driver messages on multilingual ability.

When the choice of model is unclear, Anthropic suggests starting with Claude Opus 5.6 for most workloads. Its Claude API ID is `claude-opus-5-6`.